**Q: Why would clearing `tools` in a session override succeed for one of my Claude Managed Agents agents and return 400 for another?**

Check whether the failing agent has skills. In an `agent_with_overrides` object, which adjusts an agent for a single session, clearing `tools` returns a 400 error when the session's effective `skills` is non-empty, because skills require the `read` tool. "Effective" means after overrides are applied, so skills inherited from the agent count even when your request never mentions them.

Either keep a tool list that includes `read`, or clear `skills` as well, which is always permitted. The second option in Python:

```python
session = client.beta.sessions.create(
    agent={
        "type": "agent_with_overrides",
        "id": agent.id,
        "tools": [],
        "skills": [],
    },
    environment_id=environment_id,
)
```